**Two products, two ways to shrink a history**

A PHP developer maintains a recipe-development assistant and a kitchen help chat, both on Claude Opus 5.6. The first condenses its history when a chef closes a session; the second does so once the chat reaches a set token count. Both use compaction, the beta Claude API feature that summarizes a conversation, and both need `maxTokens` of at least 16,000 (at least 64,000, streamed, at `xhigh` or `max` effort).

The limit lands in different places:

* **On demand (recipe assistant):** raise `maxTokens` on the request that asks for the summary, and write code for the case where the summary is missing.
* **At a token threshold (help chat):** raise `maxTokens` on every request that turns compaction on. A lower value can leave the summary truncated or absent, and no error is returned.